**`applies_to_all_workspaces` (Claude API federation rules)**

Setting `applies_to_all_workspaces` to true enables a Claude API federation rule for every workspace in the organization, including workspaces created later. The rule's `workspace_ids` list is then ignored at exchange time, even if it is non-empty. When the flag is not true, `workspace_id` is required at creation, and further workspaces can be added through the `/federation_rules/{federation_rule_id}/workspaces` sub-resource.

```json
"applies_to_all_workspaces": true
```